**Questions and Answers: Sequence Types Outside the Benchmark Table**

*Which sequence types have benchmarks in the email-sequence skill of Anthropic's Marketing plugin?*
The skill's table covers onboarding, lead nurture, re-engagement and win-back. For each it lists open rate, click-through rate, conversion rate and unsubscribe rate. Claude is told to provide expected benchmarks by sequence type so the user can set targets, adjusting for industry and audience if the user has given that context. Product launch, event follow-up, upgrade/upsell and educational drip have templates but no column in the table.

*What does the product launch template contain?*
It runs 4-6 emails over 2-3 weeks. The order is teaser or pre-announcement, launch announcement with full details, feature spotlight or use case, social proof and early results, limited-time offer or bonus, and last chance or reminder.

*How does the skill follow up an event?*
It plans 3-4 emails within 7-10 days: a thank you carrying key takeaways or recordings, a roundup of event resources, a related offer or next step, and a feedback survey.

*How is an upgrade pitched?*
The upgrade/upsell template takes 3-5 emails over 2-3 weeks. It celebrates a usage milestone or success, then raises a feature gap or limitation the user is hitting. Upgrade benefits with proof, a limited-time incentive and a direct comparison of plans complete it.

*What does an educational drip look like?*
This template has 5-8 emails over 4-6 weeks. An introduction explains what recipients will learn, and three lessons cover a foundational, an intermediate and an advanced concept. A practical application or exercise, a resource roundup, and graduation with next steps come after the lessons.